`--workdir` sets the working directory of the `ant` CLI worker for self-hosted Claude Managed Agents (beta). The worker downloads skills into this directory, and tools read and write their files there. Its default is `.`, the current directory. The directory has to exist before the worker starts, so create it first:

```bash
mkdir -p "$HOME/workspace"
ant beta:worker poll --workdir "$HOME/workspace"
```